Five tools become available when a user adds a particular mental health provider search to Claude: `search_providers`, `get_provider`, `get_provider_slots`, `list_accepted_insurances` and `start_booking`. All of them belong to the Rula Connector, listed on the Claude marketplace for finding a licensed mental healthcare provider who accepts the user's insurance. Rula says its connector should not be used in an emergency.